The `agent_toolset_20260401` entry of the code-reviewer agent in Claude Managed Agents (beta `managed-agents-2026-04-01`) sets the `auto` permission policy as its default and disables both web tools:

```json
{
  "type": "agent_toolset_20260401",
  "default_config": { "permission_policy": { "type": "auto" } },
  "configs": [
    { "name": "web_fetch", "enabled": false },
    { "name": "web_search", "enabled": false }
  ]
}
```

Set `enabled` to true only when the job needs the web. A `custom` tool in the same `tools` array places `permission_policy` directly on its own entry, with no `default_config` wrapper. With `auto`, a call can pause for approval: answer `deny` on unwatched runs, and never `allow` every paused call.